**Why a decided connector request can be pending again**

Suppose an owner of a Claude Enterprise organization denies a connector in claude.ai, and a member later asks for it again in the connector directory. No new record is created. The existing Connector Request, which groups members' asks for that connector, switches back to `pending`, because someone is waiting once more. With nobody waiting, it shows the latest decision instead, `approved` or `denied`, from claude.ai or from the API. The value that tracks this in the Claude API's beta Connectors API is `status`.